**An agent dropped out of fast mode after its model changed**

An agent that ran in fast mode, the premium-priced option, and then moved to a new model on Claude Managed Agents (beta) returns to `"standard"` if the update didn't mention the setting. A model update overwrites the entire `model` value, so the earlier `"fast"` isn't carried over. To stay in fast mode, confirm the new model supports it and include the value `"fast"` under the key `speed` (`Speed` in C# and Go).